The `xhigh` effort level on Claude Opus 5.5 added little score for much more money on Anthropic's SWE-bench Pro subset. Effort governs thinking, tool calling and self-verification, and the costs below are per task, not per solved task.

| Effort | Tasks solved | Cost per task |
| --- | --- | --- |
| `low` | 87.4% | $0.11 USD |
| `medium` (default) | 92.8% | $0.21 USD |
| `high` | 95.3% | $0.29 USD |
| `xhigh` | 96.7% (a single run) | $0.74 USD |